# Three Hurdles in Prosper Global's Claude Pilot and How Each Was Handled

Prosper Global, a humanitarian organization working in 30+ countries, piloted Claude across 13 teams, including work on CARM, the Community Accountability Reporting Mechanism through which communities give feedback. Its midline survey recorded an 88% average reduction in time on tracked tasks, and it reported saving more than 540 hours in one month across 29 tracked tasks. Bringing Claude into CARM involved a procurement hurdle, a consistency hurdle, and a staffing hurdle.

**Procurement.** The organization does not have a large procurement or security team. It dealt with a single provider, Anthropic, using the Claude Enterprise interface for everyday work and the Claude API for production work such as automated grading. One set of commercial terms and one Data Processing Agreement cover both. Anthropic's published documentation was enough for the team to complete its vendor security forms and a formal privacy impact assessment, and Nayid Orozco, AI Solutions and Delivery Manager, said the consolidation shortened the review.

**Consistency.** When the CARM team first ran the same feedback case more than once, Claude sometimes proposed a different severity grade. The response was to refine the grading definitions and the guidance supplied to Claude, and classifications became more consistent and more accurate afterward.

**Staffing.** Orozco said the CARM rollout is "less about the technology and more about people." The people in question are focal points, the staff who handle feedback in each country. They must learn to prompt Claude and, just as importantly, to sanity check its output. At the time of the case study, CARM was still in testing, and the team was widening its use only as that testing built confidence.